**Writing a rule instead of a list for Claude Fable 5**

Prompts tend to grow one incident at a time, until a single concern is spread over dozens of special cases. Claude Fable 5 follows instructions well enough that most behaviors can be steered with a brief instruction, with no need to name each behavior. This holds for verbosity, and it holds for *checkpoints*, the moments in a long-running workflow when the agent stops for a person.

Consider a prompt that lists every command requiring confirmation. A shorter version states the three kinds of situation that warrant a stop:

```text
Pause for the user only when the work genuinely requires them: a destructive or irreversible action, a real scope change, or input that only they can provide. If you hit one of these, ask and end the turn, rather than ending on a promise.
```

The last sentence governs how the pause happens. The model puts its question to the user and finishes the turn, and it does not close with a promise of work to come.

Defensive code can be handled in a similarly compact way. In place of a note on each function that needs no checks, the prompt draws one line at the edge of the system:

```text
Don't add error handling, fallbacks, or validation for scenarios that cannot happen. Trust internal code and framework guarantees. Only validate at system boundaries (user input, external APIs). Don't use feature flags or backwards-compatibility shims when you can just change the code.
```

Under this rule a web form and a third-party API response are validated, while a value guaranteed by the framework is trusted. The final sentence carries a condition: it applies when changing the code directly is possible.